**Bug report? I sent `updated_at[gte]` and got back a Safety Case older than my timestamp.**

That's expected behavior. The Safety Case list in Claude Platform's Safety Cases API (beta, part of the Compliance API) also includes cases slightly older than the time you send, so consecutive runs overlap. A case you've already stored also comes back when it closes or when it gets a Safety Notice, which is a message from Anthropic.

Make `id` the key for your records, and update your copy whenever a known `id` shows up again. Apply the same matching to Safety Notices: their results can repeat too, so compare by `id` before treating one as new.